Chiara leads a lab group at a university that uses Slack Enterprise Grid. Claude tells her that #microscopy is shared across multiple workspaces, yet she has only ever seen it in her own workspace's sidebar. She assumes the message is wrong.

The message can be accurate. Claude Tag, the product that puts Claude in Slack, checks each channel for guests and for sharing across workspaces before replying. A channel created at the Enterprise Grid organization level, rather than inside a single workspace, counts as shared across workspaces even when it appears in only one workspace's sidebar. It can therefore trigger shared-channel messages while looking ordinary.

Chiara should match the exact text, because fixes differ. If the reply says the channel is shared with a workspace Claude hasn't been added to, a Slack org admin adds the Claude app there. If it says only that Claude can't verify guests, she uses a channel belonging to a single workspace.